The three agent workflow patterns (sequential, parallel and evaluator-optimizer) give clear upgrade paths as requirements change, according to Anthropic's "Common workflow patterns for AI agents—and when to use them" (March 5, 2026). A sequential workflow can incorporate parallel processing at bottleneck stages, and an agentic approach can add evaluation when quality standards tighten. Anthropic says that because the patterns are modular, complete rewrites aren't needed.